At a fintech startup, Mateo locked down Claude Code's permission rules with a managed key and assumed his list of approved MCP servers was locked as well. Developers kept extending that list in their personal settings.

Two similarly named keys do separate jobs in Claude Code. The one Mateo set, `allowManagedPermissionRulesOnly`, governs permission rules and does nothing to enforce the MCP allowlist. The key that restricts the allowlist to managed settings is `allowManagedMcpServersOnly`. He needs it set to `true` beside `allowedMcpServers`, the list of servers permitted to load, in a managed settings source:

```json
{
  "allowedMcpServers": [
    { "serverUrl": "https://records.example.com/mcp" }
  ],
  "allowManagedMcpServersOnly": true
}
```

Until he does, any settings file, including `~/.claude/settings.json`, can widen the list. Servers that skip the allowlist check load even afterwards.